**Managed Agents features in Anthropic C# SDK 12.34.0 and 12.37.0**

Managed Agents support in the Anthropic C# SDK grew in two mid-2026 releases. Version 12.34.0 (2026-06-30) added event delta streaming, agent overrides, reverse pagination, vault credential injection scoping, and webhook events for agents and deployments. Version 12.37.0 (2026-07-22) added model effort, initial session events and threads delta streaming.